More than 100,000 patients onboarded since an October launch, on an app built and maintained by just two people working with Claude Code: those are the growth figures that a Claude customer case study gives for one chronic illness startup. The product came together in Y Combinator's Spring 2026 batch under pressure to ship quickly. That product is Juno, an AI health assistant whose voice and text agents run on Claude.